**Claude for Outlook on a third-party platform**

Claude for Outlook is generally available through a third-party platform, where the add-in can be used without a Claude account. With that kind of connection, Outlook supports fewer models than the Claude add-ins for Excel, PowerPoint, and Word. Keep this difference in mind when troubleshooting two symptoms on a third-party platform: messages that fail, and a model menu that is missing.